**An old snippet of mine builds a timeout object with `import httpx`. What should I import to give the Anthropic Python SDK different connect and read timeouts?**

Import `httpx2`. The SDK's `timeout` option accepts either a float or an `httpx2.Timeout` object, and the object is the one that lets you give read, write and connect their own values.

```python
import httpx2
from anthropic import Anthropic

client = Anthropic(
    timeout=httpx2.Timeout(60.0, read=5.0, write=10.0, connect=2.0),
)
```

When a single number is all you need, skip the import and pass a float, which is read as seconds: `Anthropic(timeout=20.0)` sets 20 seconds in place of the 10-minute default for non-streaming requests. Since both examples set the option on the client, they apply to all requests that the client sends.